**Worked example: following a Slack workspace's Claude Code agent from creation to deletion**

An administrator reads `GET /v1/compliance/activities` and finds this creation record. It is shortened, and the IDs are placeholders.

```json
{"type": "ccr_agent_created", "agent_id": "cagt_W", "display_name": "Support Helper", "slug": "support-helper", "slack_alias": ""}
```

The `display_name` reflects the moment of creation, while `slug` is URL-safe and unique in the organization. The empty `slack_alias` shows that plain "@Claude" mentions went to this agent. A trigger word would have appeared there otherwise, and an agent unreachable from Slack would have no such field.

No `delegation_result_policy` appears, so this agent had no value of its own for whether members review Claude Tag results from personal connectors before posting, a setting effective only on the Enterprise plan. Owners set it organization-wide on the organization-level agent, though an earlier stored value on a workspace's or channel's agent can still apply there.

Two deletion records follow:

```json
{"type": "ccr_agent_deleted", "agent_id": "cagt_W", "cascaded_agent_ids": ["cagt_A", "cagt_B"], "cascaded_agent_ids_truncated": false}
```

```json
{"type": "ccr_agent_deleted", "agent_id": "cagt_A", "cascaded_from_agent_id": "cagt_W", "cascaded_agent_ids": [], "cascaded_agent_ids_truncated": false}
```

Because `cagt_W` served the whole workspace, the request also deleted two channel agents. The list is complete, since the flag turns true only beyond the 100-entry cap. The event for `cagt_A` has an empty list and a false flag, as every cascaded event does. Agent `cagt_B` has no event here; it may be dated later or may not exist. The distinct IDs across `agent_id` and `cascaded_agent_ids` are `cagt_W`, `cagt_A` and `cagt_B`, so three agents were deleted.